Who did this work, a named person or a key? A developer at a parking meter app needs the answer to label rows in an internal Claude Code report, and has been checking whether a string contains an @ sign.

The Claude Code Analytics API, part of the Admin API, states it directly in each record's `actor` object, whose `type` selects one of two shapes. A `user_actor` carries `email_address` and represents someone who authenticated through OAuth. An `api_actor` carries `api_key_name` and represents usage authenticated with an API key.

```json
"actor": {
  "type": "user_actor",
  "email_address": "developer@example.com"
},
"organization_id": "dc9f6c26-b22c-4831-8d01-0446bada88f1"
```

The report should branch on `actor.type` and then read the matching field. The organization's UUID sits outside `actor`, in the record's own `organization_id` field.